**Two MCP servers both offer `search_docs`. How do I tell which one has Claude's docs?**

*I'm in Claude Code and assumed the tool name alone identified it.*

The tool name alone doesn't settle it. Check the name of the server that the tool comes from. A tool belongs to the Claude Platform docs MCP server only when that server's name contains `claude-platform`. Any other server's `search_docs` is a different tool that happens to share the name.

Claude Code makes the check easy, because the full tool name starts with `mcp__` and then the server name. A match looks like this:

```
mcp__claude-platform-docs__search_docs
```

If neither server's name contains `claude-platform`, you don't have the Claude Platform docs server in that session.